**Getting Claude Desktop on Windows to trust a proxy that inspects TLS**

When a corporate proxy intercepts TLS, it presents its own certificate authority, and Windows devices running Claude Desktop on 3P (third-party inference) have to trust that authority's root certificate. A user's own certificate store is the wrong place for it. The right place is **Trusted Root Certification Authorities** for the computer (Local Machine). One step remains once the root is in that store: use the system tray to exit Claude, then start it again.